The `evaluation` object, which names the permission policy behind a tool call's outcome in Claude Managed Agents, is absent when the agent names a tool that isn't enabled in the session. The server denies such a call without evaluating any policy. The event still reports the outcome at the top level as `evaluated_permission: "deny"`, so a client reading a denied event has to cope with finding no `evaluation` on it.